Greta wrote a shell loop that relaunches her team's proxy process whenever it dies and sleeps at boot until the network seems up. She can delete it. The systemd unit for Claude Code's self-hosted Agent Proxy (public beta), saved on the Linux VM as `/etc/systemd/system/agent-proxy.service`, covers ordering and restarts with these lines:

```ini
[Unit]
Wants=network-online.target
After=network-online.target

[Service]
Type=simple
NoNewPrivileges=yes
KillMode=mixed
OOMPolicy=continue
TimeoutStopSec=30
Restart=on-failure
RestartSec=5
RestartPreventExitStatus=78
```

The proxy starts after `network-online.target`. When it fails, systemd restarts it after 5 seconds, except when it exits with status 78, and a stop is given 30 seconds. This excerpt omits the unit's other lines, such as `User`, `Group`, `ExecStart` and `Environment`, which Greta still needs before she enables and starts `agent-proxy`.